Loomi Connect, a Claude marketplace plugin for Bloomreach, includes write tools that can create or update Bloomreach Search ranking rules and A/B experiments. Its listing carries a warning about these: "Search merchandising writes change live search configuration immediately for site visitors." This differs from the plugin's handling of Marketing campaigns and scenarios, which are saved as drafts.